# Annotated commit series: a Go service adopts Claude API version 2026-10-21

The repository holds two Go programs. `summarizer` calls the Claude API directly, and `archiver` calls a Claude model numbered 4.6 through Amazon Bedrock. Each is its own module.

**Commit 1, `summarizer`: rewrite Anthropic imports.** Go demands that a module at major version 2 or higher carry that version at the end of its path. The Anthropic Go SDK 2.0.0, its first release on `2026-10-21`, therefore lives at `github.com/anthropics/anthropic-sdk-go/v2`. Subpackages move with it:

```diff
- "github.com/anthropics/anthropic-sdk-go"
- "github.com/anthropics/anthropic-sdk-go/option"
+ "github.com/anthropics/anthropic-sdk-go/v2"
+ "github.com/anthropics/anthropic-sdk-go/v2/option"
```

The same Go rule renamed the module of the `ant` CLI, which became `github.com/anthropics/anthropic-cli/v2` at 2.0.0.

**Commit 2, `summarizer`: fetch the new module.** With the imports rewritten, run:

```bash
go get github.com/anthropics/anthropic-sdk-go/v2
```

**Commit 3, `summarizer`: fix code for the new version.** This covers each breaking change in `2026-10-21` that affects the service, plus the edits that SDK 2.0.0 itself needs.

**No commit for `archiver`.** On Bedrock, `2026-10-21` is not available for models numbered 4.6 or lower, so those calls keep their present API version. Because `archiver` uses the SDK, it keeps the SDK version it has. Had it set the API version by hand, it would go on sending the same value. Moving it later starts with switching to a Claude 4.7 or later model.

**Release note for the maintainer.** Commits 1 to 3 ship as one release, after `summarizer` has been tested against `2026-10-21`.